Each time a customer asks a bakery's cake-design helper for ideas, the app starts a fresh run with Claude. The developer never wrote any cleanup code, assuming that a finished conversation would vanish by itself once the last reply arrived.

His helper uses Claude Managed Agents (beta), where each run is a session started from a saved agent. Sessions are stateful resources, so a session's transcript persists until the developer deletes it. If he wants old cake conversations gone, deleting them is a step that he has to take himself.

The data handling status matches this behavior. Claude Managed Agents is not eligible for zero data retention (ZDR). There is one exception, which is self-hosted Managed Agents under Legacy ZDR. A deployment outside that case should be planned on the basis that transcripts stay until they are deleted.